A solutions consultant rehearsed an agent demonstration several times on Monday. On Tuesday, in front of colleagues, he wants the agent to begin knowing nothing, but it still recalls details from his rehearsals even after he restarts it. He is thinking about deleting the whole folder and cloning it again.

The Agent SDK Workshop (anthropics/agent-sdk-workshop), which teaches the Claude Agent SDK for Python, has a shorter route:

```bash
./workshop reset
```

This command clears all memory files and gives a fresh start. Restarting alone did not help him because the guided demo's stage 3, switched on with `ENABLE_MEMORY`, makes the agent remember across restarts. The reset removes all memory files, so he should run it only when there is nothing in them he wants to keep. On Windows he would type `python workshop reset`.